Warning a user about a weak network, or noticing that hardware was plugged in or pulled out, depends on two events in the Zoom Video SDK for Web. Shifts in network quality are reported by `network-quality-change`, with a `type` of `'uplink'` or `'downlink'` and a `level` from 0 to 5 (0 unknown, 1 bad, 5 excellent). An added or removed device is reported by `device-change`. The partner-built Zoom plugin's guide shows this handler, which calls an application helper:

```javascript
client.on('network-quality-change', (payload) => {
  const { userId, type, level } = payload;
  if (level <= 2) {
    showNetworkWarning(userId, type);
  }
});
```